**Since our security team pushed a new endpoint agent, people can't even chat in Claude Desktop. I assumed that kind of software could only interfere with tasks, since those touch local files. Is this unrelated?**

It may well be related. In Claude Desktop on third-party (3P), the standard app running in third-party inference mode through a managed configuration, endpoint security software on a device can block chats, tasks, and Code sessions alike. The effect isn't limited to tasks, where Claude works with files and tools on the user's device.

The symptom has its own troubleshooting guide, titled "Endpoint security software blocks chats, tasks, and Code sessions." To involve your Anthropic representative, generate a report through **Help → Troubleshooting → Generate Diagnostic Report**, then **Export to file**.